**Q: Why does a skill that drafts trial protocols push so hard for outside experts?**

The clinical-trial-protocol-skill in Anthropic's anthropics/life-sciences repository gives its reason directly: clinical trial protocols are "complex, high-stakes documents requiring expertise across multiple disciplines." Under the heading "PROFESSIONAL CONSULTATION STRONGLY RECOMMENDED", it names three kinds of professionals to consult: clinical trial experts, biostatisticians and regulatory affairs specialists. The skill calls that consultation essential before proceeding with clinical study planning. The recommendation is part of the skill's disclaimers, which describe the protocol it generates for a medical device or drug as preliminary.